**Q: None of our developers have admin rights on their laptops. That means they can't get around what we set for Claude Code in the Enterprise Admin Console, right?**

No. A developer doesn't need administrator access to bypass the Enterprise Admin Console settings that Claude Code applies in the terminal. Keys in the computer's managed settings limit some bypasses: `forceLoginOrgUUID`, for example, limits signing in with a personal Claude account. The console's JSON limits others, as `allowManagedHooksOnly` does for mods that run code as the developer. A few are limited only by controls outside Claude Code, including sending traffic through the developer's own proxy and certificate authority, and running `claude mcp serve` to give another program access to Claude Code's tools.